**Q: I built a reading lesson with Claude earlier in our chat. I assume I don't need to paste it again before asking for tiered versions?**

That's right. The English language arts (ELA) reference of Anthropic's `k12-lesson-differentiation` skill has Claude first detect how the lesson to be adapted reaches it, and it sorts this into four scenarios. In Scenario A the lesson was produced or discussed earlier in the conversation. In Scenario B the teacher uploads it, in B2 the teacher links it by URL, and in C no lesson is present. Your case is Scenario A, where the instruction is to use the earlier lesson directly: "Do NOT re-ask the teacher to share it."